**Certificate Maker: what the plugin produces and what it contains**

Certificate Maker is a plugin listed in the Claude marketplace at claude.com/marketplace/plugins/certificate-maker. Its input is a list of names, and its output is a set of certificates to print. The listing describes the result as "one finished page for each person, all in the same design, with the reason, the date and lines to sign on."

That description fixes both what varies and what is shared. The number of pages follows the number of people, so a list of twelve names leads to twelve pages. The design is common to the whole set, so the certificates handed out to a group match one another. Each page states the reason for the certificate, shows the date and carries lines for signatures.

The listing names four kinds of group that the plugin is meant for: a sports club, a class, a course or a team at work. In each of these, several people can receive the same kind of recognition, which suits a plugin that starts from a list and repeats one design.

Two components are included. The first is Pagespool for CairoSVG, which connects to api.pagespool.com. The second is named certificate-maker, written in lowercase with a hyphen, which distinguishes it from Certificate Maker, the name of the plugin as a whole.